**Getting a 409 when adding a Claude Tag credential. Cause?**

In the Claude Tag API (beta, Claude Enterprise only), both adding and updating a credential return `409` when the result would create one of two overlaps inside the same Bundle.

1. Its hosts and path prefixes are exactly the same as those of another credential that isn't read-only. Reordering the lists doesn't avoid the conflict.
2. It covers a host that a read-only credential already covers. Paths don't matter here, so different prefixes won't help.

A read-only credential is one with `read_only` set to `true`: the API can read it, but people change or delete it in claude.ai. List the Bundle's credentials with `GET /v1/organizations/claude_tag/bundles/{bundle_id}/credentials` to look for the one that conflicts. The API accepts overlaps of other kinds.